# What the dpa-review skill does and what it leaves to others

In Anthropic's claude-for-legal repository, the privacy-legal plugin's dpa-review skill compares a Data Processing Agreement (DPA) with the team's playbook, the negotiating positions and fallbacks kept in the plugin's config CLAUDE.md. The skill sets limits on its own role, and the table compares the work assigned to Claude with the work kept outside it.

| Topic | What Claude is told to do | What the skill does not do |
|---|---|---|
| A new DPA | Pull the team's template from the seed docs path in the config CLAUDE.md when the answer is "use our template" | Draft a DPA from scratch |
| Transfer Impact Assessment | Flag when one is needed | Perform the assessment |
| Terms outside the fallbacks | Route them per the escalation table | Decide whether to accept them |
| Next steps | End with a decision tree customized to the review | Choose the branch, which the lawyer picks |

The closing decision tree follows the `## Outputs` section of CLAUDE.md. Five default branches exist: draft the X, escalate, get more facts, watch and wait, and something else. They are described as "a starting point, not a lock-in," so Claude adapts the options to what the review produced.

A similar line divides review from execution. Reviewing a DPA is research in the skill's terms, while signing it or instructing someone to countersign for the company is the consequential act. The signing gate also reaches three less obvious routes to execution: returning an executed version, consenting to automatic execution on a counterparty platform, and instructing a signatory to execute.